A temporary sign-in rule can place a Claude for Government tenant administrator whose account is in no organization. Add the rule for the administrator's email domain, have them sign out and back in, and then remove it. Contacting Anthropic to place them is the alternative. The rule affects everyone on that domain who signs in while it exists. A person without an account gets one in the rule's organization, and a member of another organization whom the directory doesn't manage is moved there. Removing the rule afterward reverses neither effect.